**My project's session list is getting long and I keep losing track of the work I just did. Is there a way in the Python Agent SDK to give the latest session a name I'll recognize?**

Fetch the newest session with `list_sessions()`, then pass its ID to `rename_session()`:

```python
from claude_agent_sdk import list_sessions, rename_session

sessions = list_sessions(directory="/path/to/project", limit=1)
if sessions:
    rename_session(sessions[0].session_id, "Refactor auth module")
```

Since `list_sessions()` returns the most recently modified session first, `limit=1` gives you the latest one for that project directory. The `if sessions:` check skips the rename when the list is empty. On later reads, the title "Refactor auth module" shows up in the `custom_title` property of that session's `SDKSessionInfo` metadata object.